A departing paralegal signs out of Claude in Word, and the office's technician later finds an account ID still sitting among the add-in's saved settings. This is a leftover from a specific period. Versions of Claude for M365 from early December 2026 also saved two values in the settings in local storage: the ID of the Claude account and a one-way hash of the Entra ID object ID last seen on the device.

Current versions neither use nor update either value, so they reflect what those earlier versions recorded. Both stay with the settings, and signing out does not remove them. Local storage is scoped to the browser profile, which is where the technician will find them.